`usage` has five listed members in responses from Anthropic's OpenAI SDK compatibility layer for the Claude API, and they fall into two groups. The counts `prompt_tokens`, `completion_tokens` and `total_tokens` are fully supported. The breakdowns `prompt_tokens_details` and `completion_tokens_details` are always empty. This Python OpenAI SDK snippet, with `client` already pointed at `https://api.anthropic.com/v1/`, reads a supported count:

```python
response = client.chat.completions.create(
    model="claude-opus-5-6",
    messages=[{"role": "user", "content": "Who are you?"}],
)
print(response.usage.total_tokens)
```